An alerting job at an events-ticketing company has one rule: open each plugin's scan result through the Plugins API, and page the owner if it shows that the latest push from Git failed. The engineer who inherited the job wants to know whether that rule still holds.

It needs updating. A change announced on January 7, 2027 let Git-synced updates to member-owned plugins wait for their content scan while the member keeps the version they have. Plugins API code that looks for failed updates in the plugin's scan result was named as code to update, along with code that treats the newest version as the served one. The Versions and the served version guide is the reference for the rewrite.

Timing can mislead here, because the change reaches organizations gradually. The alert may behave as before in the company's organization today and still need the fix.